Microsoft Foundry has two retirement dates for Claude Opus 4.5 (`claude-opus-4-5-20251101`), and an Azure subscription's usage history determines which one holds. A subscription that sent requests to the model before January 22, 2027 keeps access until the retirement on February 22, 2027. Every other subscription follows January 22, 2027, the same date as the Claude API.